Mara runs marketing for a small skincare label and wants people on social media to make their own posts about her products. She has also wondered whether she could pay commission to people who bring in sales, and she would like to handle both from Claude.

The Claude marketplace lists a plugin for this, Hermoso Creators & Affiliates, at claude.com/marketplace/plugins/hermoso-creator-campaigns. Its listing describes it as covering influencer marketing, UGC campaigns and affiliate programs. Creator campaigns pay creators for posts, while affiliate programs pay commission on sales, so the plugin covers both of Mara's ideas. To add it, she opens the listing page and selects "Add to Claude."